A small team is making a visual checker for online shop themes: `claude-opus-5-6` opens a storefront page and looks at how it renders. They planned to format a "page loaded" sentence themselves and assemble image blocks by hand.

With the browser toolset in Anthropic's Python and TypeScript SDKs (beta), their driver, a subclass of `BetaAbstractBrowserToolset20260801`, returns typed results and the SDK produces what Claude reads.

The `screenshot` and `zoom` members each return a `BetaScreenshotResult`. Claude reads it as one image block.

The `navigate` member returns a `BetaBrowserNavigateResult`. Claude reads it as a line in this form:

```text
Navigated to {url} — {title} (HTTP {status})
```

That line gives the URL, the page title and the HTTP status. As with any successful result from the toolset, a `browser_state` block built from the driver's state report comes at the end.